**Hand-written media queries and the choice of breakpoints**

A CSS media query overrides properties at a breakpoint, a viewport width at which the design changes. Anthropic's October 2025 article "Build responsive web layouts" describes the usual manual method: begin with base styles, then add breakpoints at common device widths, namely 768px for tablets, 1024px for desktop and perhaps 1440px for large screens. At each one, the query adjusts layout, typography and spacing.

```css
.container {
  width: 100%;
  padding: 1rem;
}

@media (min-width: 768px) {
  .container {
    padding: 2rem;
  }
}

@media (min-width: 1024px) {
  .container {
    max-width: 1200px;
    margin: 0 auto;
  }
}
```

In this stylesheet the base rule gives the container full width and 1rem of padding. From 768px upward the padding becomes 2rem, and from 1024px upward the container is capped at 1200px with automatic side margins.

The strength of the method is precise control over how a layout behaves at specific viewport widths. It has two costs. The first concerns judgment: the article holds that picking the right breakpoints depends on understanding the specific content, and that generic device categories are not enough. It gives the case of a navigation menu that might need a breakpoint at 920px, a number that comes from the width at which the menu items wrap and from no device specification.

Maintenance is the second cost. Writing queries by hand means keeping duplicate or overridden styles. The example above already declares `.container` three times, with `padding` set in two places, and across large stylesheets such styles become difficult to track.